**`pause_turn` and `tool_use` side by side**

`pause_turn` and `tool_use` are both tool-related values of `stop_reason` in the Claude Messages API, and they are not interchangeable.

- `pause_turn`: the server-side sampling loop reached its iteration limit while running server tools such as web search. By default that limit is 10 iterations for each request.
- `tool_use`: Claude stopped to call a tool that the developer's own code runs. This situation never produces `pause_turn`.